One opening filter is shared by every sample attestation query for Security posture on Claude Platform:

```sql
type == "org_security_control_attestation_updated"
```

What follows that filter decides which concern the alert addresses: a risk someone accepted, a control someone attested as Failed, an editor outside an allowlist, one person's burst of changes, or an attestation that ended on its own. These five queries over Compliance API Activity Feed activities stored in a security information and event management (SIEM) system are Anthropic's sample attestation rules.